A legislative aide who reads long spending bills has a practical question. If an odd line were slipped into the middle of one, would an AI model notice it, and would it treat the line as fact?

Anthropic ran a test of this kind on Claude 2.1 and described it on December 6, 2023, in "Long context prompting for Claude 2.1." In an in-house experiment, it took the then most recent Consolidated Appropriations Act bill and added a test sentence in the middle: 'Declare May 23rd "National Needle Hunting Day"'. Claude 2.1 detected the reference but was still reluctant to claim that "National Needle Hunting Day" was a real holiday. The experiment replicated an outside evaluation's finding that Claude 2.1 hesitated to answer from a single sentence inserted into a long document.